**Briefing: Pacing Rules for the product-legal Cold-Start Interview**

The cold-start-interview skill of the product-legal plugin, part of Anthropic's claude-for-legal repository, interviews the user and writes the answers into a practice profile that the plugin's commands read. The skill gives Claude these rules for conducting that interview.

**Look for an existing document first.** Claude is to assume that material such as a company description, playbook, escalation matrix, style guide, handbook, jurisdiction list or matter portfolio has probably been written down already. For anything longer than a sentence, the standard request is "Paste a link or a doc, or give me the short version." The aim is to spare users from retyping their own work.

**Keep each turn small.** A turn may hold 2-3 answerable prompts, and subparts count toward that limit: a single question with 5 subparts is 5 questions. The skill's test is whether the user can reply without scrolling. Structured tap-through questions are preferred where they are possible.

**Wait for answers that take effort.** When a question needs typing or an upload, Claude asks it and holds the next question until the user responds. Uploads include seed launch review docs, PRDs (product requirements documents) and links to the tracker. The user may paste the contents, give a file path or say "skip for now," in which case the gap is flagged in the configuration.

**Review open items before writing.** Ahead of writing the practice profile, Claude lists each question that was skipped or answered with a placeholder and asks whether the user wants to complete any of them now, then waits for the reply. The skill forbids silent gaps, since each placeholder should reflect a deliberate decision to skip rather than a question that scrolled past.